A developer at a staffing agency is building an admin screen for reusable sets of phone settings. He has sketched five buttons, labelled list, add, view, edit and delete, and is matching each to a request.

Four of the five have a match. The Setting Templates tag of the Zoom Phone API, as inventoried in the partner-built Zoom plugin (anthropics/knowledge-work-plugins), has four operations:

```
GET   /phone/setting_templates                listSettingTemplates
POST  /phone/setting_templates                addSettingTemplate
GET   /phone/setting_templates/{templateId}   getSettingTemplate
PATCH /phone/setting_templates/{templateId}   updateSettingTemplate
```

List and add work on `/phone/setting_templates`. Viewing a setting template's details and updating it both require its `templateId` in the path. The plugin's inventory lists no delete operation under this tag, so his fifth button has nothing there to call. The separate Provision Templates tag does include a delete, `deleteProvisionTemplate`, but it acts on provision templates.